A volunteer trying a food bank coordination tool's Claude connector on her phone sends a screenshot: the allow button sits off the edge of the display, and the terms checkbox is too small to tap.

When people sign up with Claude while adding a connector, the developer's pages might open in a small browser window or in a phone's browser. That covers the login page with its Claude button, any sign-up steps for new accounts, and the permission screen where a person allows Claude to access their account. The developer should check that each one works at that size. On the permission screen, this means the client's name, the host of its `redirect_uri`, and the account's email address stay readable. Signing in with Claude is a Beta Service, so behavior can change.